**Docusign plugin: agreement tools**

The Docusign plugin for Claude includes four agreement tools, which appear one after another in the tool list on its Claude marketplace page:

- `getAllAgreements`
- `getAgreementDetails`
- `getAgreementFilterSkill`
- `getEnvelopeVsAgreementSkill`

Each name begins with `get`, and the last two end in `Skill`. They are four of the plugin's 24 listed tools.